**Q: Where on the device does Claude for M365 keep credentials? I need to know which stores hold tokens rather than content.**

Two of its stores hold credentials, and the rest hold only content.

Local storage holds the signed-in user's identity, meaning the credential the add-in presents to the model endpoint you configured. It also holds the Microsoft Entra ID tokens that Microsoft's sign-in library keeps for the add-in, such as the token Claude for Outlook uses to call Microsoft Graph. Some sign-ins managed from the Enterprise Admin Console keep those library tokens only in memory instead.

The `claude-mcp-gateways` store holds connector credentials. For each connector that your deployment configures and the user has authorized, it keeps an access token, plus a refresh token when the connector issues one.